**Q: My very first Helm install of the Claude Enterprise MCP tunnel failed. How do I retry?**

Check the release history first:

```bash
helm history mcp-tunnel -n mcp-tunnel
```

If the output shows only a failed revision 1, uninstall the release:

```bash
helm uninstall mcp-tunnel -n mcp-tunnel
```

Then install the chart again. The uninstall keeps the `mcp-tunnel` Secret, and you should keep it too, because it can hold a certificate authority (CA) that is already on the tunnel and that setup preserves.

Uninstalling is the fix only for this case. After a failed upgrade, or in any other situation, the release stays installed. Installs with another install name use that name in place of `mcp-tunnel` in both commands.